**Someone told me that an AI agent answers most of the people who contact Anthropic's sales team. Is that true?**

By Anthropic's own account, yes. Its sales team rebuilt its inbound process with Claude Managed Agents, and Carl Johnson, a sales development leader at Anthropic, says that a Claude-powered buying agent now answers most inbound customers. The claim is "most," which is short of all, and it concerns inbound customers. Johnson also describes how the change altered the way the sales team works, in the piece "How Anthropic's sales team rebuilt inbound with Claude Managed Agents."